Did the upload land or not? After a `5xx` on a create-version request to the Claude Enterprise Plugins API, the status alone doesn't say, since the version might have been stored anyway. The exception is `503 registration_pending`, which confirms storage. Answering the question for the other errors requires a value captured ahead of the upload, so a pipeline's first step is to fetch the plugin and record its `latest_version_id`.